**Q: I assumed a Managed Agents session always needs a token to mount a GitHub repo, even an open-source one. True in the Ruby SDK?**

That has been out of date since version 1.70.0 (2026-09-10) of the Anthropic Ruby SDK, which added support for mounting public GitHub repositories in Managed Agents sessions without an `authorization_token`. The change names public repositories only.

Version 1.70.0 included three more API additions:

- Managed Agents gained auto mode tool permissions.
- The web_fetch tool gained the `content_too_large` error code.
- User profiles gained the `user-profiles-2026-09-04` beta value and `external_user_details`.

If your code branches on web_fetch error codes, add a case for `content_too_large`.